**Our finance lead needs to join a Workspace, so I planned to add her with `workspace_billing`. That works on the add-member call, right?**

It doesn't. The Claude API's beta Create Workspace Member endpoint types its `workspace_role` body parameter as `BetaNoBillingWorkspaceRole`, and that role cannot be `workspace_billing`. The four values you can choose from are:

- `"workspace_admin"`
- `"workspace_developer"`
- `"workspace_restricted_developer"`
- `"workspace_user"`

So a POST to `/v1/organizations/workspaces/{workspace_id}/members` has to carry one of those four strings. You may have seen `workspace_billing` listed among the roles of the returned member object, which uses a wider type, but it isn't available as an input when creating a member.